**The own-certificates option for Claude Enterprise MCP tunnels**

Using your own certificates means that you, and not the setup component, issue the server certificate for an MCP tunnel in Claude Enterprise. That choice puts renewal on your team: no job renews a server certificate that you issued, and once it expires, requests fail. The picture differs when the setup component issues the server certificate. In that case your task is to check that renewal runs.